**A project's chats can be read but not continued**

When a Claude Desktop user can open a project's chats and tasks yet can't carry them further, the project may be archived, and unarchiving it is the way to resume. The rule covers projects archived before the change as well as new ones, and the act of archiving halts any work in progress. It was introduced on 2026-12-31 in v20.12914.0 for third-party (3P) deployments that have turned on `projectCoordinatorEnabled`.